**Tracing on Claude Platform: two forms of OpenTelemetry**

Claude Platform supports OpenTelemetry in two forms, SDK tracing and API tracing. The two differ in what they cover, so a team should compare their coverage before choosing one.

SDK tracing is set up in the developer's own project. The developer runs the install command for the programming language in use, sets up a tracer provider, and then adjusts behavior through SDK options and environment variables. Because the install command is specific to each language, a command copied from a project in a different language is not the one to use.

API tracing is set up by adding a destination. A destination can be added through the Admin API, which is the API for organization management, or in the Console. Part of that setup is selecting workspaces for the destination.

The traces themselves are built from spans. Each span has a name and carries attributes, and spans are linked to one another as parents and children. Reading a trace therefore means identifying a span by name, seeing where it sits relative to its parent and its children, and inspecting its attributes.

Two further parts of the OpenTelemetry support shape how traces should be interpreted. Claude Platform defines content modes, which come with limits, and it defines rules for token counting. A team that plans to use token figures from its traces should learn those counting rules first.